**Walkthrough: a hurried owner goes through smb-onboard**

This sequence follows the instructions that the smb-onboard skill in Anthropic's Small Business plugin gives Claude for setting up a business owner, applied to an owner who is short on time.

**First, the category question.** Claude is told to ask about a type of tool and connect whatever the owner names: "Let's start with your bookkeeping — what do you use?" If the owner has no such tool, Claude explains what the zero-connector path (working with nothing connected) gives them and names the category, not a product: "once you have a bookkeeping tool connected, this gets deeper."

**Second, the demo.** Suppose the owner names QuickBooks and the connection takes a long time. The prove-value demo, a real run on the connected tool, still comes before the interview, every time and without exception. In the skill's example, Claude says, "QuickBooks is live. Let me pull your last 30 days of cash flow — takes about 10 seconds." It runs cash-flow-snapshot, shows the results and then turns to its questions.

**Third, a shorter interview.** The full interview has five questions. Because this owner has signaled a hurry, Claude may compress it to three: industry, headaches and tools. Those three are never to be skipped.

**Last, the profile.** Claude shows the draft business profile, waits for approval and only then writes it. The sample in the skill's gotchas.md file, filled with example data, has nine fields: Business, Size, Top headaches, Connected tools, Country, Currency, Financial year end, Weekly cadence and Onboarded, which holds a date. The skill's reasoning is that a silent write feels intrusive and removes the owner's chance to correct misheard answers, while a preview confirms understanding and often surfaces a correction that would otherwise go unsaid.